A backend developer asks Claude to clone a private GitLab project, fix a typo and push the change. The clone over HTTPS fails, though Claude read the same project's issues a minute earlier. He suspects an expired token.

The failure is expected in Claude Tag. The GitLab connector is API-only: its token authenticates GitLab API requests and doesn't authenticate git. Over HTTPS, cloning a private project fails, and so does pushing to any project, even with the connector in place.

With GitLab, he can still have Claude read and search projects, manage issues, comment on merge requests and check pipeline status through the GitLab REST API. To clone a repository into the session workspace, the repository has to be connected through GitHub instead, which uses the separately installed Claude GitHub App.